Two browser problems in the Zoom Meeting SDK have short checks attached. When a component fails to render, the wrong container may be in use, and the element to inspect is `zoomAppRoot`. When COOP/COEP headers are missing, the possible result is a SharedArrayBuffer error, and adding those headers is the fix. Both entries sit in the "Web-Specific Issues" table of the Meeting SDK troubleshooting guide in the partner-built Zoom plugin for Claude.